**The `lost` variable in the Linked billing refresh sample**

`lost` records whether a first refresh request might have taken effect without a usable answer, in Anthropic's Python sample for Linked billing (Claude Platform OAuth, beta). It becomes True for an `httpx2.TransportError` that isn't a connect error or connect timeout, and for any status of 500 or above that isn't a refusal. A refusal is a `503` with top-level `"type": "error"` in its body plus a `retry-after` header. Statuses under 500 never set it.

```python
try:
    response = httpx2.post(TOKEN_URL, json=request, timeout=REQUEST_TIMEOUT)
    lost = is_lost(response)
except (httpx2.ConnectError, httpx2.ConnectTimeout):
    save_tokens(connection_id, tokens)
    raise
except httpx2.TransportError:
    lost = True
```